A systems administrator wrote a small script that drops the company's Claude settings into a file on each laptop. A week later he finds that a curious employee opened the file and changed a value the security team wanted fixed.

In Claude Desktop on 3P, the deployment that runs inference through a third-party provider, users can edit the local configuration file, so it's the wrong place for locked settings. Those should be delivered from the Enterprise Admin Console, an MDM profile, or a bootstrap server.

Timing matters too. Admins decide which settings users shouldn't change and set each one before the first user signs in. The console alone doesn't keep a device on those settings, so enforcement also takes `forceLoginOrgUUID` in a machine-level managed profile. Afterward, a test device shows which settings users can still change.